Paying for a higher Claude tier buys little when a cheaper model already handles nearly everything in the workload. Anthropic measured this on one coding subset, where the model one tier below Claude Fable 5.1, left at default effort, performed as well as Claude Fable 5.1 for a fraction of the cost. Neither model had much left to gain on those tasks. A workload in that state is called saturated, and the cheaper of two saturating models is the one to choose.